**How does the Anthropic SDK figure out who I am when my code never passes a credential? And which wins if I have two?**

Both the SDK and the `ant` command-line tool locate credentials by themselves. They read the `ANTHROPIC_API_KEY` environment variable automatically. They also pick up the credentials from `ant auth login` automatically, but only when that variable isn't set. That is why the Python SDK client can be created with no arguments:

```python
import anthropic

client = anthropic.Anthropic()
```

With both present, the variable takes priority over automatic use of the sign-in. A forgotten `ANTHROPIC_API_KEY` from an earlier project will therefore keep your login from being used, so check for it when you switch to signing in.